**I had the impression that the Lumonic plugin for Claude has only one LX tool, a validator. Is that right?**

There are three, and the validator is just one of them. The Lumonic plugin, which connects Claude to permission-aware portfolio monitoring and reporting data, provides these tools for LX expressions:

- `lx_validate`
- `lx_resolve`
- `lx_traceback_url`

Validating LX expressions is one of the uses that Lumonic's Claude marketplace listing names outright, which may be why `lx_validate` is the tool you remembered. The same listing also names inspecting source context or traceback links among the plugin's uses. All three tool names share the `lx_` prefix, so they are easy to pick out from the plugin's other tools.